**Five times the room of Claude Opus 4.5 and 4.1**

Moving from Claude Opus 4.5 or Claude Opus 4.1 to Claude Opus 5.6 takes the token capacity from 200k to 1M, and no beta header has to be sent to get it. Keep in mind that the same text can take up to about 35 percent more tokens on Claude Opus 5.6 than on those two models, so the gain in actual text may be smaller than the ratio suggests. The limit that grew is the context window.